**Rollout of my Claude Enterprise MCP tunnel change looks clean. Anything left to do?**

Yes, test the tunnel with a tool call. That test is the step that follows an applied change, whether you deployed with Helm, Argo CD, `kubectl apply` or Docker Compose.

Do it once the deployment checks have passed. On Kubernetes, that means no old pod is left and each new pod is Ready. On Docker Compose, the proxy's log shows `mcp-proxy listening`, and the tunnel client's log shows `relay authenticated` with no `at capacity` line.

There is one exception: the tool call test isn't called for at this point when you applied the change as part of another procedure's steps.